**I assumed only pushes count toward the per-session Git quota on self-hosted Claude Managed Agents. Do clones count? And can I turn the quota off?**

Clones count. `git.max_session_transfer_bytes` (`CMA_GIT__MAX_SESSION_TRANSFER_BYTES`) adds uploads and downloads together, measuring the Git traffic that one server carries for one session. The default is `8589934592` bytes (8 GiB). Once a session reaches it, the server answers the session's next Git requests with a `403`.

The total isn't a lifetime figure: it goes back to zero whenever a sandbox picks up the session. To remove the cap, set the value to `0`. Any other value must be at least `1048576`.